**Q: Can I just enable HIPAA readiness and ZDR on our one Claude API org? Production needs the first, and our Claude Code users need the second.**

One organization can't hold both. HIPAA readiness and zero data retention (ZDR) cannot coexist on a single first-party (1P) API organization. If you need HIPAA-ready production API usage and also ZDR for Claude Code, you'll need separate organization IDs, one for each. The split matters under Anthropic's Business Associate Agreement (BAA): Claude Code isn't an Eligible Service on a HIPAA-ready API organization, while Claude Code on a 1P API organization with ZDR is. The ZDR side can't use Covered Models such as Claude Fable 5 unless Anthropic has expressly authorized it.